**Q: If I install a lot of skills, Claude loads all of them for every task and slows down, doesn't it?**

No. Agent Skills, the folders of instructions, scripts, and resources that Anthropic introduced for Claude, are loaded selectively. According to Anthropic, while Claude works on a task it scans the skills available to it and looks for relevant matches. It accesses a skill only when that skill is relevant to the task at hand.

Even after finding a match, Claude doesn't pull in everything. It loads only the minimal information and files it needs. Anthropic says this approach keeps Claude fast while still giving it access to the specialized expertise packaged in the skill.